An alert fires at a ticket-resale company whenever an agent's reported spend exceeds its limit, and it goes off on sessions that stopped exactly as designed. One was capped at 50 cents and shows 53.

The alert rule is too strict for Claude Managed Agents (beta). A session budget is enforced between model requests. The request that pushes the total over the cap was admitted while the session was under it, and it completes before the pause. On a session whose `stop_reason` is `budget_reached`, `usage.list_cost` (spend at public list rates, in cents) therefore reads at `max_list_cost` or a fraction above it, and `"53"` against `"50"` is no billing error. Model spend past the cap is at most one model request per thread. The tool calls in that response still run, and their web searches and running time count too, so the alert needs a margin.